**Is the C# SDK for Claude one library, or several?**

*I'm new to .NET work with Claude. I opened the anthropics/anthropic-sdk-csharp repository expecting a single project, and it looks like more than that. What is in there?*

The anthropics/anthropic-sdk-csharp repository is a workspace, meaning one repository that holds multiple Anthropic C# SDK packages. There are seven of them:

- `Anthropic`, the core Anthropic SDK
- `Anthropic.Bedrock`, the Bedrock provider
- `Anthropic.Foundry`, the Foundry provider
- `Anthropic.Vertex`, the Vertex AI provider
- `Anthropic.Aws`, the AWS provider
- `Anthropic.GoogleCloud`, the Google Cloud provider
- `Anthropic.Mcp`, which holds MCP helpers

That makes one core package, five provider packages and one helper package. Each of the seven keeps its own changelog.